**Worked example: from a rough account to a structured step**

This example uses an invented process to show how the template of the `/process-doc` skill, in Anthropic's Operations plugin, organizes a loose description into a standard operating procedure (SOP).

Suppose an office manager writes: "When a new person joins, Dana orders a laptop about a week ahead, and then Luis sets it up. We don't handle phones." The account is informal, and the skill accepts that. Its "Start messy" tip says that a perfect description is unnecessary, since the user can say how things work today and the skill has Claude supply the structure. The manager has also followed another tip, "Name the people", whose reasoning is that even if roles change, knowing who does what today helps get the process right.

The template gives each piece of the account a place. Purpose covers why the process exists and what it accomplishes, here getting a working laptop to a new hire. Scope lists what is included and excluded, so laptops are in and phones are out. Process Flow may be an ASCII flowchart or a step-by-step description, and for this process a description could read: order the laptop, then set it up.

Under Detailed Steps, every named step carries four fields. Who is the role, When is the trigger or timing, How is the detailed instructions, and Output is what the step produces. The first step could be filled in like this:

```markdown
#### Step 1: Order laptop
- **Who**: Purchasing coordinator (Dana)
- **When**: About a week before the start date
- **How**: Place an order for one laptop
- **Output**: Laptop ready for setup
```

Step 2, the setup handled by Luis, would use the same format.